The new version of Claude projects (beta) keeps projects with the account they belong to when a user is removed from a Team or Enterprise organization. Other members of the organization can't open those projects after the removal. If the account is re-added, its projects come back. Organization data exports don't include this beta version of projects yet.